An infrastructure team lets an agent on Claude Managed Agents write and run maintenance scripts, with a human approving each call to a database-reset tool. For convenience, the scripts run in a place where the team's `ANTHROPIC_API_KEY` is readable. That convenience undermines the approval step.

The client is built on the Managed Agents TypeScript reference custom tool loop (`@anthropic-ai/sdk` 1.19.0 or later), Anthropic's example for tools that the developer's code executes. That loop accepts the first processed `user.tool_confirmation` event for a call as the decision, whoever sent it. A script that can use an API key can therefore send that event and approve its own call. The same holds for a script that can use a Claude API access token or a self-hosted worker's cloud credentials. The team should keep all three kinds of credential out of the script's reach.